# Briefing: telehealth/support and field collaboration apps in the Zoom Plugin

**Where the guidance lives.** The anthropics/knowledge-work-plugins GitHub repository contains the Zoom Plugin under `partner-built/zoom-plugin`. It is a partner-built plugin for Claude that helps choose the right Zoom surface, shape implementations and debug failures. Its Video SDK skill has a React Native reference with a short list of high-level scenarios, numbered as follows:

1. Branded mobile collaboration app
2. Telehealth/support app
3. Creator/live event companion
4. Enterprise field collaboration

This briefing covers the second and fourth entries, both of which state that sessions are joined from mobile.

**Telehealth/support app.** The sessions in this scenario are described as secured, and they are joined from mobile clients. The plugin's instruction for this kind of app is to apply strict handling of camera and microphone permissions and of consent. In its words: "Apply strict camera/mic permission and consent handling."

**Enterprise field collaboration.** Here the people joining are operators, and what they join on mobile are task sessions. The plugin directs the developer to use helper modules for two purposes: audio/video controls and remote assistance patterns.

**How the two differ.** Both entries touch on audio and video, from different directions. The telehealth/support entry deals with permission and consent for the camera and microphone. The field collaboration entry deals with controls for audio and video, reached through helper modules, and adds remote assistance. The session types differ as well, with secured sessions in the first case and task sessions in the second.